**Keeping one busy repository from using up the Code Review budget**

A single busy repository can use up a Code Review budget, and the Claude Code 2.1.354 release notes (December 21, 2026) reported a control for this. You can cap monthly spending for only that repository, or choose a default that applies to each repository. The caps are optional, and they are set as monthly spend limits per repository in Code Review admin settings.